**Exporting wallets, contacts and accounting setup from TRES**

A list of an organization's wallets comes out of TRES Finance as Organization Wallets, with `exportFormat` INTERNAL_ACCOUNTS. Contacts use CONTACTS and Third Party Addresses use THIRD_PARTY_ADDRESSES. Those three are classed under the `entitiesType` ACCOUNTS. For the Chart of Account the code is CHART_OF_ACCOUNT, for ERP Rules it is ERP_RULES, and for Connected Custodians it is CONNECTED_CUSTODIANS; the tres-report-create skill in the TRES Finance plugin for Claude Code lists this second trio under GENERAL.